The plugin-settings skill in the plugin-dev plugin (anthropics/claude-plugins-official) sets three expectations for Claude Code plugin settings files, the per-project files named in the form `.claude/plugin-name.local.md`. They should be readable by the user only, which the skill expresses as `chmod 600`. They should not be committed to git. They should also not be shared between users. The skill lists these points under Permissions in its security considerations.